**How does listing skill versions look on Google Cloud, Anthropic managed? I can't figure out where the workspace goes.**

On Google Cloud (Anthropic managed), the workspace goes in the URL, along with the project. The beta List Skill Versions request looks like this:

```bash
curl https://claude.googleapis.com/v1/projects/$ANTHROPIC_GOOGLE_CLOUD_PROJECT/locations/global/workspaces/$ANTHROPIC_GOOGLE_CLOUD_WORKSPACE_ID/invoke/v1/skills/$SKILL_ID/versions \
    -H 'anthropic-version: 2026-10-21' \
    -H "Authorization: Bearer $(gcloud auth application-default print-access-token)"
```

The host is `claude.googleapis.com`. After it come the project, the `global` location and the workspace ID, then `/invoke` followed by the usual Claude API path `/v1/skills/$SKILL_ID/versions`. For authentication, the bearer token in the `Authorization` header is an access token printed by `gcloud auth application-default print-access-token`. The `anthropic-version` header is `2026-10-21`.